**I generated an MCP server from our OpenAPI spec, and the tool descriptions are huge. I figured Claude Code takes the full text regardless of size. Does it?**

That assumption stopped holding with Claude Code 2.1.84, released March 26, 2026. The release capped MCP (Model Context Protocol) tool descriptions and server instructions at 2KB. Its stated purpose was your exact case: preventing OpenAPI-generated servers from bloating context.

The cap covered both kinds of text, the tool descriptions and the server instructions. If your generator produces descriptions beyond 2KB, shortening them keeps them within the cap that 2.1.84 introduced. Run `claude --version` to see whether your install includes the change.